**`scheduled_time` listeners need a cron scheduler**

`scheduled_time` is the time-based event for listeners, the event-driven TypeScript scripts in the Claude Agent SDK email-agent demo. Listeners for this event require a cron scheduler to trigger them. Their cron expressions are stored separately from the listener, for example in a config file or a database, as mappings from a listener ID to an expression:

```typescript
interface ScheduleConfig {
  listenerId: string;
  cron: string;
}
```